**Should a Claude Code prompt spell out which line to change?**

A developer whose validation step crashes for users with no email might be tempted to type exact directions: open `userService.ts`, locate `validate`, insert a null check on line 42. Claude Code does not need that walkthrough, since it is able to look through the code and find the place on its own. The request works better when it reports the crash, asks for graceful handling and asks for a test. This prompting habit is summed up as "state the outcome, not the steps."